**Text before the tool call: a case Claude API code has to handle**

Sometimes a Claude response that calls a tool also contains text, and those text blocks might come before the call in the `content` array. A program that assumes the call sits in first position would then pick up a text block. Scanning the array and matching on each block's type avoids the assumption. With the Anthropic Python SDK, the scan ends at the `tool_use` block, from which the program reads `tool_use.name`, `tool_use.input` and `tool_use.id`:

```python
tool_use = next(block for block in response.content if block.type == "tool_use")
```